A team discussing a piece of work can keep its replies, comments and edits together on one note. Claude is able to join that discussion too, reading what teammates replied and continuing from the point where the thread stopped. The feature is labeled "Collaborate" in the Claude marketplace listing for Jetpost, a plugin described as a shared inbox for a user, their team and their AI.